Over a weekend, an independent developer wrote a polished proposal for a new Model Context Protocol (MCP) feature, and she now expects it to go straight to formal review. It cannot yet, because nobody backs it.

An MCP Specification Enhancement Proposal (SEP), the design document for a protocol feature or process, needs sponsorship before formal review. The sponsor is either a working group or the Core Maintainer group. Most proposals start with a working group, and Core Maintainer sponsorship is the exception, so her practical move is to find the working group that covers her area.

She should also compare the idea with the current focus on the MCP roadmap. SEPs outside the roadmap's priority areas face a longer queue and a higher bar.